# Questions and answers on interpreting totalVI results

These answers describe the guidance on CITE-seq analysis in the scvi-tools skill of Anthropic's Bio-Research plugin, from the repository anthropics/knowledge-work-plugins. CITE-seq combines scRNA-seq with protein surface markers, and totalVI is the model that learns from both.

**When does a gene count as significantly different between two clusters?**
Two conditions have to hold at once in `de_rna`, the RNA differential expression table. The `is_de_fdr_0.05` column must be true, and `lfc_mean` must be greater than 1 in absolute value, so values above 1 and values below -1 both qualify.

```python
de_rna[(de_rna['is_de_fdr_0.05']) & (abs(de_rna['lfc_mean']) > 1)]
```

**Can surface proteins be compared between clusters too?**
Yes. The skill's totalVI reference reuses the RNA call and adds `mode="protein"`, here for Leiden clusters "0" and "1", then prints the first 20 rows.

```python
de_protein = model.differential_expression(
    groupby="leiden",
    group1="0",
    group2="1",
    mode="protein"
)
print(de_protein.head(20))
```

**Is weak protein clustering a sign of a fault?**
When it results from having few proteins, the reference's troubleshooting table calls it normal. The explanation given is that totalVI uses RNA for structure.

**What should change after a memory error?**
The table traces memory errors to an excess of genes and recommends lowering `n_top_genes`, the number of highly variable genes kept for RNA. The reference's pipeline function `analyze_citeseq` sets this to 4000 by default.